A video-editing assistant starts an export that takes several minutes. In testing with `claude-opus-5-6`, the developer sees the model tell the user that the export is under way and end its turn. His loop treats `end_turn` as the finish, so the export's outcome never reaches the conversation.

The assistant uses async tools on the Messages API (Claude Opus 4.8 and newer): a slow call gets a `tool_result` with `status: "running"` first and its outcome later. The wait tool, `wait_20261101`, is for moments when Claude has nothing else to do or say. Calling it isn't required while a call runs. When Claude has a report or an answer for the user, it can give it and end the turn.

That's normal, and the work isn't over. The loop should keep waiting, then send the export's result in a new `user` message.